**Lifetime of an `inference_geo` pin**

An `inference_geo` pin in Claude Managed Agents, which determines the geography serving model requests, is fixed for a session's lifetime and can't change mid-session. There are two places to decide it. It can be set on the agent, or it can be set or cleared for a single session through a `model` override supplied at session create.